A hardware wholesaler keeps his accounts in MYOB and has connected nothing else. He asks whether he will make payroll and assumes Claude can read his bank balance from the same place.

It cannot come from there. In the cash-flow-snapshot skill, part of Anthropic's small-business plugin, MYOB supplies the accounts receivable (AR) and accounts payable (AP) data for MYOB shops. It is read-only and holds no bank or cash balances at all, so the skill tells Claude never to source an opening balance from it. The skill's fallback is to ask: "What's in the business account right now, and as of what date?" A balance is never assumed. If nobody knows it, the output is headed "no opening balance — net change only" and cash-on-hand is dropped from the risk flags.